At a renewable-energy firm on Claude Enterprise, the data engineers keep a sticky note on their monitors: change the model before starting. The company's chosen starting model suits most staff, but the engineers want a more capable one. Their administrator, Rune, doesn't want to change it for the whole company.

He can leave the organization default model, the model that new conversations start on across the organization, as it is. In Claude Enterprise, a custom role can carry its own default model, which overrides the organization default for that role's members.

Rune sets the more capable model as the default on the custom role applied to the data engineering group. Members of that role now begin new conversations on it, while members whose role has no default of its own stay under the organization default.